Before approving an AI reviewer for her team, Ingrid, a staff engineer, has two questions. What confines the commands that the agents run, and what confirms that a claimed bug or fix is real rather than asserted?

The `pr-review-crew` quickstart in anthropics/claude-quickstarts answers them in two files.

`sandbox.py` provides the jail for every command, the hook on every tool call and each step's limits. The README says every command an agent runs, and every test the crew's code runs, goes inside `bubblewrap` with no network and no key. Commands can still read files the user can read, so the crew belongs on a machine or CI runner with no secrets in files.

`checks.py` holds what the crew's own code runs: each proof, each fix and all the fixes together. A proof is a failing test for a bug, and the code executes it.